**I've been told to install the Claude Science desktop app, but I can't get it. A colleague has older work in it too. What happened?**

That advice is out of date. The standalone Claude Science desktop app has closed, and Claude Science has moved into Claude, where it is something you turn on. As a new user, you turn on Claude Science in Claude and work from there.

Your colleague used the old app, so they can bring that work over by going to claude.ai/move-claude-science and adding it to Claude. Anthropic also has a migration FAQ for former users of the app. The closed Claude Science app is different from the Claude desktop app, which is what you use to run Claude Science code on your own computer.